A support-tools developer needs just the words that Claude wrote, so that she can print them for her colleagues. Logging whole messages gives her nested objects, and her workaround of stringifying them and trimming the braces keeps breaking.

In the TypeScript Claude Agent SDK, Claude's responses arrive as messages of type `assistant`, and the text sits in a content block inside them. The way to extract it has three steps: confirm that the message is an assistant message with a `message` field, find the block in `message.message.content` whose `type` is `'text'`, and read its `text` property after checking that it exists. With `q` as the async iterable returned by `query()`:

```typescript
for await (const message of q) {
  if (message.type === 'assistant' && message.message) {
    const textContent = message.message.content.find((c: any) => c.type === 'text');
    if (textContent && 'text' in textContent) {
      console.log(textContent.text);
    }
  }
}
```